Analysts at a brewery ask Claude to run a sales report through an MCP server. The report takes ten minutes and sometimes begins with a sign-in. Their administrator, Olu, wants a longer wait for this one server and no change for the rest.

Claude Desktop on 3P provides `toolTimeoutSec` in each `managedMcpServers` entry. It is the maximum time in seconds that Claude waits for one tool call to that server, and it takes the place of `mcpToolTimeoutSec` for those calls. Left empty, the entry uses the MCP tool call timeout.

```json
"toolTimeoutSec": 900
```

The value must be a whole number from 5 to 3600, and anything else is ignored. Progress messages from the server do not extend the limit. Time that a user spends on a sign-in or consent step during the call counts toward it, so a server that asks for sign-in needs a generous value.